A regulatory associate opens a proposed policy change and finds a warning at the top saying the underlying rule might not be in force. She wants to know where it came from.

It comes from the policy-redraft skill in the `regulatory-legal` plugin, part of Anthropic's anthropics/claude-for-legal repository. Before drafting, the skill tells Claude to verify that the rule is current, using the same rule-status check as the plugin's policy-diff skill. When Claude cannot confirm the status, it is to emit this banner:

```
⚠️ RULE STATUS UNVERIFIED
```

The banner's full text explains the reason: final rules "are frequently stayed, enjoined, delayed, or rescinded after publication." It tells the reader not to apply the redraft until the rule's status is confirmed at the Federal Register docket or with outside counsel, which is her next task.